URL-path secrets fall outside what vaults in Claude Managed Agents (beta) can substitute. A vault's environment-variable credential replaces its placeholder in request headers and body only, so a secret embedded in the path is never filled in. Slack incoming-webhook URLs are an example of an endpoint that cannot be vaulted for this reason. Switch to header-based auth: for Slack, call `chat.postMessage` with a bot token in the `Authorization` header.